A moving company keeps one long-lived conversation per household, from the first quote to delivery day. On Tuesday the developer switched the planning agent to the newer team setup with background runs enabled. Conversations opened on Wednesday use it, while a family's conversation from last week behaves as it always did.

This is how Claude Managed Agents (beta) handles a change of `multiagent` type. When `agents.update()` moves an agent from `coordinator` to `multiagent_20261001`, sessions that already exist keep the old block; the new one doesn't reach them. Last week's session still has a `coordinator` agent, which delegates only to its listed agents and can't start workflow runs (background runs of many agents in phases).

To get the new block, the company creates a new session, with a budget since workflows are on:

```python
session = client.beta.sessions.create(
    agent=planner.id, environment_id=env.id,
    budget={"type": "limit", "max_list_cost": {"amount": "2500", "currency": "USD"}},  # $25
)
```